Dele runs many short, unrelated Claude Code sessions. His shared configuration requests hour-long prompt caching in several places, and 1-hour cache writes are billed at a higher rate. He had started commenting out each entry before work and restoring it afterward.

One variable replaces that routine. `FORCE_PROMPT_CACHING_5M=1` forces the 5-minute prompt cache TTL (the cache's lifetime) even when the 1-hour TTL would otherwise apply.

```bash
export FORCE_PROMPT_CACHING_5M=1
claude
```

It overrides three environment variables, `CLAUDE_CODE_PROMPT_CACHE_TTL`, `CLAUDE_CODE_SUBAGENT_PROMPT_CACHE_TTL`, and `ENABLE_PROMPT_CACHING_1H`, plus two settings, `promptCacheTtl` and `subagentPromptCacheTtl`. Dele can leave all five untouched. Because he sets the override in his shell, it lasts only for that terminal session.